**Q: For the escalation question in litigation-legal setup, I can give a role instead of a person's name, can't I?**

Yes. The plain-English escalation question in Pillar 1 (Risk calibration) of the `/cold-start-interview` skill, part of the litigation-legal plugin in anthropics/claude-for-legal, accepts a name, a role, or "I decide myself."

It asks who a matter goes to when it needs something above your authority. The skill gives three examples: a settlement offer above your band, a demand you can't answer alone, and a hold decision that needs the GC (general counsel). Claude is told to ask it directly, and the skill budgets about one minute for it.